**Q: A colleague said I can skip typing a company description during product-legal setup and hand over our 10-K instead. True?**

True. In Part 1 of the `cold-start-interview` skill, from the product-legal plugin in Anthropic's anthropics/claude-for-legal repository, you can paste a link to the company website, its "about" page, its Wikipedia article or its latest 10-K, and Claude is directed to extract what it needs. The other route is a one-sentence version covering what the company sells, to whom, and how. For the "how," the skill lists direct sales, channel, marketplace or subscription.